Lucía runs a small online shop and wants Claude to pull order data from her shipping provider's API during Claude Code cloud sessions, without the key sitting on the machine where Claude runs commands.

A network secret fits. It is an API key or token stored on an Anthropic-hosted cloud environment so that Claude can call that API. The key lives outside the session's VM. Once a request has left the VM, Anthropic's agent proxy adds the key if the request is headed to one of the hosts Lucía listed.

This is not total isolation. Sessions can use the key, and if the shipping API repeats it in a response, they can read it too. Lucía should therefore save a narrowly scoped key, not one with broad access to her account.